To pair Claude's replies with her records, the developer of a wine-club app zipped two arrays together: the bottles she had submitted in bulk and the tasting notes that came back. A subscriber then found a note about a crisp white attached to a heavy red.

Position is not a safe link, because the results of a Message Batch, a group of Claude API requests submitted together, arrive in any order. The dependable link is `custom_id`, the label she sets on each request when creating the batch. In the Claude Ruby SDK it comes back as `entry.custom_id`:

```ruby
results = {}
client.messages.batches.results_streaming(batch.id).each do |entry|
  results[entry.custom_id] = entry.result
end

note = results["bottle-88"]
```

If the request for that bottle was created with `custom_id: "bottle-88"`, the lookup finds its result wherever it appeared in the stream.